A veterinary clinic chain has four deployments in different states and one question after the network team finishes configuring the HTTP forward proxy: what comes next for each? All four are installs of an MCP tunnel stack in Claude Enterprise.

For each install, take the first case in this order that applies:

1. **Setup failed:** run setup again. As soon as it passes, revoke any setup token, finish what failed, and check that the tunnel client uses the forward proxy.
2. **New install begun with the steps to add a cluster or host:** resume those steps where they stopped.
3. **Any other new install:** follow the Helm or Docker Compose setup from its start, or from where it stopped. That setup includes revoking any setup token.
4. **Running stack:** apply the change, then continue with token revocation and the forward proxy check.

Order matters, so a new install whose setup failed belongs to case 1.